`${CLAUDE_PROJECT_DIR}` is a path placeholder for Claude Code hooks that resolves to the directory the session started in. If you launch the session with the `--worktree` flag, that starting directory is the worktree. One exception applies on Claude Code v2.1.345 or later: after you run `/cd` to change directory, command hooks that are defined only in the new directory's settings get the new directory as the value.